**Q: Can I use the Compliance API download to see a Claude Data dashboard's old drafts, or the alternate variants of a Claude Motion film?**

No, the export has only the current content. For a Claude Data dashboard (`claude_dashboards`) or a Claude Motion film (`claude_motion`), the ZIP archive from the Download Code Artifact Content endpoint also has the Artifact's content, in `files/_data.jsonl`.

For a dashboard, that file covers its page, its queries, the rows that editors saved and saved query results. For a film, it covers the code, the text, the changes that editors made and a list of the media files.

The current content can change without a new version. The file omits earlier versions, a dashboard's drafts and a film's other variants, and it can hold material that a film doesn't show.